Imagine a document-processing agent in Claude Managed Agents (beta), type `multiagent_20261001`, with dynamic workflows on, that should use only workers its developer picked. Setting `subagents.inline_agents` to `{"type": "disabled"}` covers just part of the job. The same value must also go on `inline_agents` under `workflows`, so that neither setting lets the agent delegate to agents it defines itself. The chosen workers still have to be declared for workflows, and the place to list them is `workflows.predefined_agents`.